A video-production house wants a timeline of each editor's desktop session with Claude, including which scripts and footage lists sat in the working folder. The developer expects the session record to reveal the whole folder.

It will not. A local session is one that runs on a user's machine, and the Compliance API does not include on-device activity from such a session when that activity is never sent to Anthropic. A local file that Claude did not read is the standard example: it stayed on the device, so the API has nothing to return about it.

What the local session transcript endpoints do carry, for Claude Enterprise data, is user prompts, assistant responses and tool activity. The timeline can be built from those three elements. It should be presented as a record of the exchange with Claude, not as an inventory of the editor's disk or of everything that happened on the machine.